**`claude doctor`, the shell form of Claude Code's diagnostic**

`claude doctor` is run from your shell, outside any Claude Code session. It is the diagnostic to use when the `claude` command won't start at all. Its counterpart, the slash command `/doctor`, is typed inside a session, so it is the choice once Claude Code is up and running.

```bash
claude doctor
```